"Can we call this report finished?" asks the platform lead at a food delivery app. A developer has scripted a sweep of every Slack workspace and channel to show how Claude is configured in each one.

The script uses the Claude Tag API, a beta for Claude Enterprise organizations only, which fits the job but has known gaps. It shows a Bundle (a named set of access such as connectors and repositories) as attached only to channels and workspaces. It omits Bundles that Claude Tag manages, channels that aren't set up, and Enterprise Grid workspaces that aren't set up. Channels shared across Grid workspaces can also behave differently from what the API returns.

So the report is a partial picture. The developer keeps the script, reads every page of each list, and adds a step that checks claude.ai for access and channels that the lists leave out.